**Design note: audit log placement for encryption key and Safety Case routes**

On Claude Models on Google Cloud (Anthropic managed), Google Cloud records API routes in one of two audit log types, Data Access or Admin Activity. Data Access is the usual one, and it is off by default. Two groups of Admin-only routes depart from the usual placement, and a log query has to allow for both.

**Encryption keys.** An organization manages its encryption key registrations under `/v1/organizations/external_keys`, using `externalKeys.create`, `externalKeys.get`, `externalKeys.list`, `externalKeys.update`, and `externalKeys.delete`. All five routes go to Admin Activity, so even `GET /v1/organizations/external_keys` appears there instead of in Data Access. Of the predefined roles, `roles/claude.admin` alone has these permissions. Callers holding only `roles/claude.user` or `roles/claude.viewer` are refused for reads as well as writes.

**Safety Cases.** The compliance permissions authorize the Safety Cases API across all of the organization's workspaces, and they too are absent from every predefined role except Admin. Their routes are split between the logs:

| Permission | Log type |
| --- | --- |
| `complianceReviewCases.update` | Admin Activity |
| `complianceReviewCases.get` | Data Access |
| `complianceReviewCases.list` | Data Access |
| `complianceReviewNotices.list` | Data Access |
| `complianceReviewItems.get` | Data Access |

The first row is `POST /v1/compliance/review/cases/{id}/respond`, which answers a case and thereby closes it. The last row is `GET /v1/compliance/review/items/{id}`, through which a caller sees flagged messages' prompts and responses.

The HTTP method does not predict the log. A GET for a key registration is an Admin Activity entry, whereas a GET for a flagged item is a Data Access entry that is captured only once those logs are turned on.